**`compliance_api_in_use` (Claude API error)**

`compliance_api_in_use` is an error code in the Claude API's Compliance Settings, and it has HTTP status 400.

```
error_code: "compliance_api_in_use"
```

It means that the Compliance API can't be disabled, because the organization has a feature that requires it. The error message says which feature that is. For help with this error, the Claude API documentation says to contact Anthropic support.